A graduate student who writes simulation code has heard that Claude Code can list all of his sessions on one screen, but he doesn't know how to get there. The screen is called agent view, which Anthropic introduced on May 11, 2026, and it has two entry points. If he is already inside a session, any session, he presses the left arrow key. If he is at a terminal prompt, he runs this command:

```
claude agents
```

Both routes open the same agent view, the one place in the CLI for managing all Claude Code sessions. The arrow key suits the times when he is in the middle of a conversation with Claude, and the command suits the times when he is starting from the shell.